Tekton, the 3D historic-building reconstruction platform that won Anthropic's Build Day hackathon in June 2026, ran its verification entirely on Claude Opus 4.8. Independent verifier sub-agents, meaning separate agents assigned to check the work, graded each reconstruction in isolated context windows. Self-correction loops rechecked where components were placed until all 20 tests passed. Every build was measured against the historical record and its citations.